**Meridian's 90% accuracy floor**

Meridian is a fictional engineering consultancy in a Claude Academy lesson on choosing a Claude model. Each month it receives 50 project reports in Markdown, and one prompt pulls three fields from each: the project ID, the schedule status, and the top risk. A wrong answer means someone checks that report by hand, which takes about 5 minutes. Meridian's engineers can absorb 5 such checks a month. Since 5 of 50 is 10%, its accuracy floor (the share of cases a model must get right to ship) is 90%.